With the TwinMind connector, Claude can pull full meeting context, meaning it fetches complete summaries and transcripts from TwinMind, an AI meeting memory app. TwinMind's Claude marketplace listing names three things Claude can do with that material: draft follow-ups, recap decisions, or prepare the user for their next call.